A public Claude profile shows other people its owner's username, name, profile photo, bio, links, achievements, and collections, plus the artifacts the owner has added with their view, reuse, and heart counts. People who aren't signed in can see the page too, but it doesn't show them the name, photo, or heart counts. Profiles can't be viewed in some regions. Claude profiles are in beta on Ultra plans, and making one public requires Pro, Max, or Ultra.